**SEP-1577: Sampling With Tools**

SEP-1577, titled "Sampling With Tools", is a Standards Track proposal for the Model Context Protocol (MCP). Olivier Chafik authored it, its creation date is 2025-09-30, and its status is Final. It is kept as a historical record of the design as accepted, so protocol changes made after finalization are not reflected in it. For authoritative requirements, an implementer should consult the current MCP specification and its changelog.